**If a saving doesn't hurt quality, it can't hurt users either, correct?**

Not quite, because users also feel waiting time. Several Claude API cost levers add latency. Batch processing leaves output quality intact, yet it slows delivery more than any other lever. Re-running failed tasks at higher effort adds delay too. For a project that has to meet both a budget and a speed target, report seconds beside dollars for each change so that the slowdown is visible next to the saving. If response time turns out to be the real constraint rather than spend, the claude-api skill has a sibling workflow for that, `latency-optimize`.